**I was going to encode frames right inside the Zoom Video SDK callbacks on Linux, then call cleanup from a callback when the session ends. That's fine, isn't it?**

Neither part is a good plan. Callbacks in the Zoom Video SDK for Linux execute on the SDK's own internal threads. The thread safety guidance in the Zoom plugin's video-sdk/linux skill says not to perform heavy operations inside them, and it recommends message queues for asynchronous processing. For your encoder, that means the callback puts the work on a queue and the encoding happens elsewhere. The same guidance says not to call `cleanup()` inside callbacks, so that call has to be made from code outside any SDK callback.